**Our claude.ai tunnel page carries a Beta badge from when we joined early. Does "migration" for Claude Enterprise MCP tunnels apply to us, or is it just about version bumps?**

It applies to you. Migration covers two cases: upgrading the release of the tunnel stack (the containers that link claude.ai to your private Model Context Protocol servers) and leaving the claude.ai research preview.

Yours looks like the second case. A research preview tunnel's page shows a **Beta** badge or **Beta token**, or has no **Connect tokens** section. Research preview organizations already have **Tunnels** in **Organization settings**, but they still need to ask for access before upgrading. Send that request to your Anthropic account team with the organization ID from **Organization settings > Organization and access**.